# Worked example: a blood pressure endpoint

Suppose a two-arm randomized trial has one primary endpoint, mean change from baseline in systolic blood pressure at 6 months. This is how the plan in Anthropic's clinical-trial-protocol skill (anthropics/life-sciences) handles it.

The primary analysis runs in the Intent-to-Treat (ITT) population. A participant randomized to the intervention who ended up on the control treatment still counts in the intervention arm, since ITT takes all randomized participants as assigned and excludes nobody. The skill prefers it for efficacy because it is conservative and keeps randomization intact.

Blood pressure change is continuous, so the model is ANCOVA (analysis of covariance):

```
Y = Treatment + Baseline_Value + Age + Sex + [Stratification_Factors] + Error
```

The results give least squares means, the difference between treatments, its 95% confidence interval, a two-sided p-value and an effect size. Normality is checked with Shapiro-Wilk and Q-Q plots and equal variances with Levene's test; a violation calls for a transformation or a nonparametric test. The plan's third check, Schoenfeld residuals for proportional hazards, belongs to time-to-event models.

With one primary endpoint, no multiplicity adjustment applies. A second primary endpoint would need a named adjustment or a hierarchical order, and the 2–5 secondary endpoints, also analyzed in ITT, would follow hierarchical testing, Bonferroni/Holm, or unadjusted exploratory analysis.

Four sensitivity analyses follow: per-protocol, complete case, alternative missing data methods and unadjusted. If the dose threshold is set at the skill's example of ≥80%, a participant who took 70% of planned doses drops out of the Per-Protocol population, as does anyone who missed a required efficacy assessment or had a major deviation affecting efficacy. That supportive analysis estimates the effect under ideal adherence.